**Q: Give me the two-minute version for standup: what's the same, what's cheaper and what's risky going from Claude Fable 5.1 to 5.2?**

Claude Fable 5.2 is mostly a drop-in replacement. The API surface, always-on adaptive thinking, the forced tool choice restriction and the data retention requirement all match Claude Fable 5.1. Prices fall to $8 USD per million input tokens and $40 USD per million output tokens, from $10 USD and $50 USD.

Four changes can break code:

- Failing the prefix check, which catches edits to earlier turns, returns a 400 error.
- Claude Fable 5.1 can't read Claude Fable 5.2's thinking blocks.
- `computer_20251124` returns a 400 error outside Amazon Bedrock.
- With the beta advisor tool, a Claude Fable 5.2 executor accepts only Claude Fable 5.2 or Claude Mythos 5.2 as advisor.